The PandaDoc connector for Claude, listed in the Claude Marketplace, includes five tools for creating, changing and sending documents:

- `pandadoc_documents_create`
- `pandadoc_documents_create_from_markdown`
- `pandadoc_documents_update`
- `pandadoc_documents_send`
- `pandadoc_documents_status_change`

Two of them create documents, one updates a document, one sends it, and one changes its status. Each name begins with the prefix `pandadoc_documents_`.